**Who controls the text on a connector card**

Two kinds of text on a Claude Connectors Directory card have different owners. No partner can tailor the disclaimer that appears on connector cards, because that wording is general. The other text comes entirely from the connector's author, who enters it in the submission portal, and Anthropic has no ability to edit it. That author-written text is the detail card description.